Google's permission page includes a checkbox, and whether the user selected it is the detail to confirm for one connection error in Claude Desktop on 3P. The case applies when the inference provider is Claude Models on Google Cloud (Anthropic managed), Anthropic's Claude API with billing through Google Cloud. Ask the user about that checkbox when the app displays the message `Claude didn’t get the access it needs`.